**Q: How do I get started with Atlassian MCP in Claude Code? Any sample prompts?**

First connect your Atlassian Cloud account, then give the Atlassian MCP plugin prompts in natural language. Its Claude marketplace listing suggests four to try:

- "Create Jira tasks from these meeting notes"
- "Generate a weekly status report for the Engineering project and publish to Confluence"
- "Search our Confluence for documentation about the authentication system"
- "Convert this spec document into a backlog with an Epic and child tickets"

Together these cover creating Jira tasks, publishing a report to Confluence, searching Confluence documentation and building a backlog from a spec.